**Q: Ruby dev, new to the Claude SDKs. To send a null `speed` on a fallback entry, do I need a wrapper type or special constant?**

A: Not in Ruby. The Ruby, Python and TypeScript SDKs all accept the language's own null value directly on a fallback entry, the object that names a model to take over a refused request.

```ruby
{model: model, speed: nil}
```

```python
{"model": model, "speed": None}
```

```typescript
{ model, speed: null }
```

Keep the `speed` key in the entry, because a null value and a missing key can behave differently. In client-side fallback, null removes `speed` from the retry, while a missing key retries a fast mode request at `"fast"`.